Nadia manages a small design studio where the same mobile number was used to verify Claude accounts for three staff members. A new hire tries that number and is told it is already in use. One of the three older accounts is barely used anymore.

Claude allows at most three accounts to be verified with one phone number, and Nadia has two ways forward. If she knows which email addresses belong to those verified accounts, she can log in to one of them and contact Claude's Support team to ask for help unlinking the phone number from it. After Support unlinks the number, it can be used to verify a different account. The other route is for the new hire to enter a different phone number that hasn't been used for verification yet.